**Reference: The Mitratech Legal Tools, Grouped by Subject**

Mitratech Legal is the Claude marketplace plugin for working with Mitratech TeamConnect. Its listing says that most of its tools only read data, and that Claude asks the user for approval before any tool that creates, changes or deletes a TeamConnect record. The listing gives its tools alphabetically; here they are grouped by the subject in their names.

**Names that begin with create, change or delete**
- `create_record`
- `create_matter_involved`
- `change_project_phase`
- `delete_record`

**Records, documents and contacts**
- `get_record`
- `get_record_subresource`
- `get_record_categories`
- `get_document_content`
- `find_contact_identity`

**Invoices, timekeepers and approvals**
- `get_invoice_line_items`
- `invoice_review_bundle`
- `get_timekeeper_rates`
- `list_approval_requests`
- `get_approval_request`

**Categories, custom fields and lookups**
- `get_category_definition`
- `get_custom_field_definitions`
- `get_custom_fields`
- `get_lookup_items`
- `list_lookup_tables`

**Projects, object types, rules and search views**
- `get_project_field_catalog`
- `list_project_types`
- `list_object_types`
- `get_rule`
- `get_search_view`

Comparing the groups shows how the names are distributed. Four of these names open with `create`, `change` or `delete`, the same three verbs that the listing's approval rule uses. Nearly all the others open with `get`, `list` or `find`, and `invoice_review_bundle` is the one name that follows neither pattern. The approval rule itself is worded in terms of what a tool does to a record in TeamConnect: when a tool would create, change or delete one, Claude seeks the user's approval first.